Moving a batch workload off Claude Sonnet 4.6 can trim 50 cents from each million input tokens and $2.50 from each million output tokens. On Claude's Message Batches API, Sonnet 4.6 is billed at $1.50 input and $7.50 output per million tokens (MTok), while the cheaper Sonnet rate is $1 and $5. Three models offer that lower rate: Claude Sonnet 5, Claude Sonnet 5.5 and Claude Sonnet 5.6.